An electronics reseller's developer fears one scenario above all: a back-office assistant slashes a laptop's price or orders a thousand cables, and nobody sees it first. His workaround so far is to give the assistant no write access.

The Claude for commerce merchant agent allows writes through staging. Every write it proposes, whether a listing update, a price change, an inventory action, a promotion, or a campaign, becomes a staged change with a server-generated ID. The operator sees it as a preview card.

Guardrails limit these changes. They include maximum price move, promotion depth, restock size, campaign budget, and protected fields. Each check runs twice: when the change is staged and again when it is applied. A laptop markdown therefore faces the maximum price move guardrail at both moments, and it applies only after a person approves it outside the conversation.

The open-source reference implementation is at https://github.com/anthropics/commerce-agents.